**I thought the data security part of the clinical-trial-protocol skill dealt only with electronic systems. Does it skip paper records?**

It covers both. For physical records, the skill in Anthropic's anthropics/life-sciences repository calls for source documents and regulatory documents to be stored in locked cabinets, with access restricted to authorized site personnel. For electronic systems, it calls for secure, password-protected servers, encryption during storage and transmission, and role-based access with unique user IDs. Audit trails are to be 21 CFR Part 11 compliant, logging all data entries, modifications and deletions with user ID and timestamp. The guidance also asks for regular automated backups and a disaster recovery plan.